**Reading the colors in a TRES transaction diagram**

A red `#dc2626` arrow marks an outflow, a green `#16a34a` arrow an inflow and an orange `#ea580c` arrow the gas payment, and each arrow's label takes the same color. Nodes are told apart by fill and stroke: the smart contract is filled `#EEEDFE` and outlined `#7F77DD`, the internal wallet that sends is `#EAF3DE` outlined `#639922`, and the internal wallet that receives is `#dcfce7` outlined `#16a34a`. The palette belongs to tres-tx-story, the skill in the TRES Finance plugin for Claude Code that diagrams transactions.